Update a Telemetry Destination in the Claude API can be called with curl against `https://api.anthropic.com`. The destination's `tdst_...` ID goes in the path, and the request carries a JSON content type, the `anthropic-version: 2026-10-21` header, and the API key as a bearer token. The JSON body needs at least one field to change.

```bash
curl https://api.anthropic.com/v1/organizations/telemetry_destinations/$DESTINATION_ID \
    -H 'Content-Type: application/json' \
    -H 'anthropic-version: 2026-10-21' \
    -H "Authorization: Bearer $ANTHROPIC_API_KEY" \
    -d '{"display_name": "Production traces"}'
```